**Choosing a format string for Claude's date/time tool**

A time alone, like "14:30", comes from the format string `"%H:%M"`. A date like "March 15, 2024" comes from `"%B %d, %Y"`. A full timestamp like "2024-03-15 14:30:45" comes from `"%Y-%m-%d %H:%M:%S"`, which is the default when no format is passed. These strings are values for the `date_format` parameter of an example Python tool function that Claude can call on Google Cloud's Vertex AI, `get_current_datetime`:

```python
from datetime import datetime

def get_current_datetime(date_format="%Y-%m-%d %H:%M:%S"):
    if not date_format:
        raise ValueError("date_format cannot be empty")
    return datetime.now().strftime(date_format)
```